**Checklist: the eight core questions of demand-intake**

Every run of the demand-intake skill (litigation-legal plugin, Anthropic's claude-for-legal repository) asks these eight questions before a demand letter is drafted.

1. **Demand type.** One value from this list:
```
payment | breach-cure | cease-desist | employment-separation | preservation | other
```
2. **Parties.** The sender is the user's company, with the specific entity if it has several. The recipient is recorded by name, entity and address. The audience is whoever actually reads the letter: the GC (general counsel), the CEO, an individual or in-house legal. The relationship is one of:
```
customer | vendor | ex-employee | competitor | third-party | other
```
3. **Triggering event.** The skill asks what happened and when, since dates matter for statutes of limitations and notice periods, and what evidence is available, such as contracts, emails, records or witnesses.
4. **Legal or contractual basis.** This covers specific contract sections where applicable, governing law, and the statutes or rules relied on. Placeholders are acceptable, because the draft flags `[CITE:___]` anyway.
5. **Desired outcome.** "Resolution" is not an accepted answer. The asks must be specific, and several asks are ordered as primary or fallback.
6. **Deadlines.** Both the external deadline and the recipient's compliance deadline are captured.
7. **Prior outreach.** The skill asks what has already been raised informally.
8. **Distribution.** Delivery method, signer and copies close the list.

At question 3 the user is invited to share documents: "If you can share the underlying contract, correspondence, or evidence, the draft will be materially sharper. Paths work."